**Q: I'm trying to connect our MCP server to Claude Tag. I chose Custom connector and set the credential type to MCP Connector, but the server isn't in the picker and I can't find anywhere to type a URL. What now?**

The option you're missing is **Add custom connector…**, which is where an admin enters an MCP server's URL in Claude Tag and clicks **Verify connector**. If you don't see that option, ask an Owner to add the server for your organization. Servers that an organization has already added on claude.ai show up with a **Custom** badge in the list that opens when you click **Add** on the **Claude's connectors** tab, and you can select them there.